A `product_surface` value starting with `office_agents` marks a Claude for Microsoft 365 session in Excel, PowerPoint, Word, or Outlook. For sessions from those four applications, access through the Compliance API has been out of beta since September 24, 2026. The endpoints that made this move are the local session endpoints.